# Configuration review: three proposed MCP tool search settings for Claude Desktop on 3P

A colleague proposed these changes for a fleet of Claude Desktop third-party (3P) deployments. MCP tool search is the feature that loads MCP tool schemas on demand.

| # | Deployment | Goal | Proposed change |
|---|---|---|---|
| 1 | Microsoft Foundry | On | `ENABLE_TOOL_SEARCH` set to `true` |
| 2 | Amazon Bedrock, no custom base URL, current app | On | `toolSearchEnabled` set to `true` |
| 3 | Claude API, no custom base URL, current app | Off | New managed settings with `ENABLE_TOOL_SEARCH` set to `false` |

**Change 1: rejected.** Foundry has tool search off by default, and the environment variable doesn't enable it there. The working control is `toolSearchEnabled` set to `true`. That setting also lifts the suppression of experimental betas, so requests will carry Claude Code's other experimental beta headers and fields. Confirm first that the proxy or provider forwards and accepts them, or requests can fail with HTTP 400.

**Change 2: unnecessary.** With no custom base URL, Amazon Bedrock, Amazon Bedrock Mantle, Claude API and Google Cloud's Agent Platform have tool search on from Claude Desktop 1.49585.0, with Claude Code's experimental beta features left on. The key matters only for app versions before that, where tool search is off by default and `toolSearchEnabled` turns it on.

**Change 3: right variable, risky method.** For providers with no custom base URL, `ENABLE_TOOL_SEARCH` set to `false` belongs in the `env` block of Claude Code managed settings on the device. However, new managed settings can replace Claude Desktop's policy, sandbox included. Redo this change using the procedure "Add a key to Claude Code managed settings".